**Q: How does the business-pulse skill decide which tool to call for each part of the report, and does it work through them one at a time?**

The business-pulse skill, part of Anthropic's Small Business plugin in the GitHub repository anthropics/knowledge-work-plugins, keeps that mapping in a reference file named `data_sources.md`. The file gives an exact mapping from each section of the pulse report, such as Cash & Finance, Revenue & Sales and Pipeline, to the MCP tool (a call exposed by a connected app's connector) that produces its data. On ordering, the instruction is set in bold: "Dispatch all calls in a single parallel batch". Claude is told not to pull serially, so the ledger, payment and HubSpot calls are meant to go out together.